**Capturing the screen with the Claude computer toolset**

To get an image of the screen, the computer toolset of the Claude Messages API offers a dedicated member tool, `screenshot`. An application recognizes a call to it by a `tool_use` block that carries the two values below. The API reference calls that block type `ComputerScreenshotToolUseBlock`, one of the variants in the `ComputerToolUseBlock` union.

```json
{
  "name": "screenshot",
  "toolset_name": "computer"
}
```